**Will a search tool displace the results I already send?**

*My support bot attaches a product page to the opening message as a `search_result` block. Next sprint I'm adding a lookup tool. Will Claude stop citing the attached page once tool results start arriving?*

It won't. In the Claude Messages API, a `search_result` block is your own content packaged with a `source` and a `title`, and one conversation can hold blocks from both routes: top-level content in a user message, and results returned by your custom tool. With citations enabled, a supported model such as Claude Opus 5.6 (`claude-opus-5-6`) cites from either kind. Citations are off by default, so set `"citations": {"enabled": true}` on every block.

Managed Agents works differently: it accepts `search_result` blocks only in tool results, and its `agent.message` events don't include citations.